The `/runbook` skill in Anthropic's Operations plugin advises writers to "Include failure modes" in a runbook. By failure modes it means what can go wrong at each step and what to do about it. This is the second of the skill's three tips. The skill's template has a matching place for the response, since every step of the Procedure carries an "If it fails" line saying what to do.